**Listing participants with or without the local user (Zoom Video SDK for Linux)**

An app that wants everyone in a session except itself calls `getRemoteUsers()` in the Zoom Video SDK for Linux, while a list that also contains the local user comes from `getAllUsers()`. Either result has the type `IVideoSDKVector<IZoomVideoSDKUser*>*`. When only the current user is needed, `getMyself()` supplies a single `IZoomVideoSDKUser*`. The Zoom plugin's video-sdk skill documents all three on the session object, `IZoomVideoSDKSession`.

```cpp
// Remote users only (excluding self)
IVideoSDKVector<IZoomVideoSDKUser*>* remote = session->getRemoteUsers();
```